Getting a PDF from local disk onto Claude Platform in Ruby takes three pieces: a `Pathname` for the location, an `Anthropic::FilePart` that pairs the path with a content type such as `application/pdf`, and a call that delivers it to the Claude Files API. That call is `client.files.upload`, available without a beta header in the Anthropic Ruby SDK from 1.64.0.

```ruby
require "pathname"

part = Anthropic::FilePart.new(Pathname("report.pdf"), content_type: "application/pdf")
file = client.files.upload(file: part)
file.id
```

The last line reads the identifier from the returned object.